**When I join a Zoom Video SDK for Web session late, how do I show the people who already have their cameras on?**

Fetch the participant list and attach each video yourself. The example in the video-sdk skill of the partner-built Zoom plugin, in Anthropic's knowledge-work-plugins repository, first waits 500 ms so that all participants are loaded. It then calls `client.getAllUser()` and runs `stream.attachVideo()` for every user whose `bVideoOn` is true, skipping the current user.

```javascript
async function renderExistingParticipants() {
  await new Promise(resolve => setTimeout(resolve, 500));

  const users = client.getAllUser();
  const currentUserId = client.getCurrentUserInfo().userId;

  for (const user of users) {
    if (user.bVideoOn && user.userId !== currentUserId) {
      const element = await stream.attachVideo(user.userId, VideoQuality.Video_360P);
      document.getElementById(`video-${user.userId}`).appendChild(element);
    }
  }
}
```